An online bookstore's support agent must look up orders in the shop's own database, using code that runs on the shop's servers. Custom tools in Claude Managed Agents (beta) fit this: the agent requests the call, and the application runs it. The request arrives as an `agent.custom_tool_use` event containing the tool's name, its input and an `evaluated_permission` outcome. If the call is allowed, the shop runs the lookup and replies with a `user.custom_tool_result` event. In Python, where `event` is that tool call and `call_tool` is the shop's own function:

```python
client.beta.sessions.events.send(
    session.id,
    events=[
        {
            "type": "user.custom_tool_result",
            "custom_tool_use_id": event.id,
            "content": [
                {"type": "text", "text": call_tool(event.name, event.input)}
            ],
        },
    ],
)
```

The event's ID ties the result to the call. That parameter, `custom_tool_use_id`, is `customToolUseId` in Java, `customToolUseID` in PHP and `CustomToolUseID` in C# and Go. The tool's output goes in `content`.